`bashOutputMaxChars`, available in Claude Code v2.1.261 or later, takes a positive integer: the number of characters of successful Bash or PowerShell output that Claude receives inline. Claude Code clamps the value into the range `4000` to `128000`. With the key unset, Claude gets up to 30,000 characters inline. Setting it also has a side effect on the environment: Claude Code then ignores the `BASH_MAX_OUTPUT_LENGTH` variable.